The self-assessment in the Impact Assessment Document, defined by the Optimization Function Selection skill of Anthropic's bio-research plugin, scores the X-axis and the Y-axis separately as Low, Medium or High. Each score is backed by evidence, by comparable projects or benchmarks, and by key PubMed papers. An overall assessment then asks three yes-or-no questions: whether the project scores on at least one axis, whether it has strong justification, and whether it aligns with the user's values. A two-axis plot marks the project, with reference projects plotted for context.